`googlecloud.NewClient` constructs the Go SDK client, in beta, for Claude Models on Google Cloud (Anthropic managed), the Anthropic-operated Claude API reached through a Google Cloud project. It takes a context and a `googlecloud.ClientConfig{}` value, and it returns two results: a `*googlecloud.Client` and an error.

```bash
go get github.com/anthropics/anthropic-sdk-go/v2
```

```go
import "github.com/anthropics/anthropic-sdk-go/v2/googlecloud"

client, err := googlecloud.NewClient(ctx, googlecloud.ClientConfig{})
```